**Our root Claude Approvals policy is still in observe mode, but `services/billing` enforces its own. The root rules tagged `nested: inherit` still protect billing, right?**

They don't, at least not yet. Every Claude Approvals policy file has its own `mode`. As long as the root `.claude/approvals.yml` has `mode: observe`, none of its rules count under a directory's enforcing policy file.

The `nested: inherit` marker normally keeps a parent's rule counting in subdirectories that have their own policy file, but those rules are no exception here. They're left out along with the rest while the root observes. To get them working under `services/billing/.claude/approvals.yml`, enforce the root policy by deleting its `mode: observe` line and merging that change into the default branch.